**Quick comparison, please: `zodOutputFormat()` versus `jsonSchemaOutputFormat()` in the Claude TypeScript SDK. Same behavior, different input?**

They match on the way out and differ on the way back. Both helpers prepare a schema for structured outputs, the feature that makes Claude's response follow a JSON schema, and by default both transform that schema identically before it is sent.

Validation is the difference. `zodOutputFormat()` validates the response, and `jsonSchemaOutputFormat()` does not. This matters for constraints the API doesn't support. Suppose a rating field declares `minimum: 1` and the response carries `0`. With `jsonSchemaOutputFormat()`, that value lands in `parsed_output` uncaught. If your code depends on such a constraint, use `zodOutputFormat()` or add your own check after the call.